The supersession pattern in Anthropic's `build-mcp-app` skill (in the `mcp-server-dev` plugin) disables older copies of an MCP app widget. Each instance computes `seq = Date.now() + Math.random()` and posts it on a shared `BroadcastChannel`. An instance that receives a higher `seq` sets `superseded = true` and adds a `superseded` class to the body, styled with opacity .45 and pointer-events none. Outbound messages pass through `safeSend`, which skips `app.sendMessage` once superseded.

```js
let superseded = false;
const seq = Date.now() + Math.random();
const bc = new BroadcastChannel("my-widget");
bc.onmessage = (e) => {
  if (e.data?.seq > seq) {
    superseded = true;
    document.body.classList.add("superseded"); // opacity:.45; pointer-events:none
  }
};
bc.postMessage({ seq });

// Guard outbound calls:
function safeSend(msg) {
  if (!superseded) app.sendMessage(msg);
}
```